A router whose prompt bars it from answering the customer needed a way to request a serial number, so the session gave it one extra sentence allowing that. The situation arose because no fold had been done yet: the sole change, `diagnostics` called as a tool, was taken out of worklist order and the router kept its routing role. This happened in the support-desk example of anthropics/single-agent-loop-kit, in the as-tool example run of 2026-10-09.